**We have 999 active workspaces plus Default. Are we full?**

*Counted them today on Claude Platform. I thought we'd hit the ceiling, and I was going to delete Default to free a slot.*

You have one slot left. The default cap is 1,000 workspaces for each organization, and neither the default workspace nor archived workspaces are counted against it. Getting rid of Default wouldn't help, and it isn't possible anyway: every organization has a default workspace, and it can't be deleted, archived or renamed. If you expect to need more than 1,000, contact your account team. Trying to create a workspace once you're at the limit returns a `400` error with the message `Workspace limit reached`.